**Q: Text is duplicating in my thread in the assistant-ui × Claude Managed Agents quickstart. Where do I start looking?**

Start in `lib/managed-agents/reducer.ts`. In this quickstart from the anthropics/claude-quickstarts repository, that file is one pure function that maps Managed Agents session events to assistant-ui messages, and it knows nothing about React or fetch. A rendering question such as "why did the text duplicate" or "why is the gate not showing" is answered by finding which branch of `applyEvent` handled which event. A unit test covers the mapping by folding the golden turn from the wire protocol:

```
npm test
```

If your fix changes how events map to messages, the quickstart's setup guide advises changing the test first.